`ports` and its companion flag `ports_truncated` describe the ports of a Claude Tag domain entry in the Activity Feed events `ccr_agent_proxy_rule_created` and `ccr_agent_proxy_rule_updated`. `ports` lists the entry's ports and is empty if the entry matches all of them. `ports_truncated` is `true` when a long list was cut. For an organization that uses a customer-managed encryption key or couldn't be checked for one, these events leave out details of the change. The Claude Tag API is a beta, and only Claude Enterprise organizations have access to it.